**Where does `async_tools` take effect when I set it on a deployment?**

*I never create the sessions myself, since cron does that. So how would they get async tools? Claude Managed Agents.*

They get them from the deployment. Put this field on the scheduled deployment, and the session that each run creates has async tools:

```json
"async_tools": {"type": "enabled"}
```

Setting it is recommended for every new deployment, whether you create it with curl or with `client.beta.deployments.create(...)` in Python. One consequence needs attention: async tools change how a client answers calls, so any client code that responds to calls from these sessions should be written with that in mind. Scheduled deployments are in beta and require the `managed-agents-2026-04-01` header.